**HTTP 403 when testing a Claude Tag gateway from a direct message**

If Claude reports HTTP 403 and the reason begins with `request blocked: federated connections work only in agent sessions`, the request came from a personal session. A direct message with `@Claude` is one example, and such a session runs under an individual's own account. The remedy is to open a new thread in a Slack channel where the connection applies and retry there. A Slack channel gives Claude an agent session, the only kind of session in which Claude Tag gateways and other federated connections function.